**If we switch our Microsoft Foundry setup from Anthropic hosting to Azure hosting, which Claude models drop off the classifier refusals list?**

Seven drop off. For the Messages API, Microsoft Foundry (hosted on Anthropic) lists these models and Microsoft Foundry (hosted on Azure) doesn't:

- Claude Fable 5.2, Claude Fable 5.1 and Claude Fable 5
- Claude Mythos 5.2, Claude Mythos 5.1 and Claude Mythos 5
- Claude Opus 5.6

Two whole families go, plus one Opus version. Five models stay on both lists: Claude Opus 5.5, Claude Opus 5, Claude Sonnet 5.6, Claude Sonnet 5.5 and Claude Haiku 5.5. Keep your refusal check for those. A classifier refusal, where a safety check declines the request, returns HTTP 200 with `stop_reason` set to `refusal`.